Priyanka Rao had just taken over IT procurement at a logistics company. A colleague at another firm described their Claude Enterprise contract as "pay for access, then pay for what people use," but her own paperwork listed two tiers of seats, each with a cap on usage. She wondered whether one of them had misunderstood the product.

Both descriptions were accurate. Claude Enterprise organizations can be on different billing models. The current one is usage-based, where the seat fee buys access and consumption is billed separately. Some organizations, including Priyanka's, are still on older seat-based Enterprise plans, which use two seat types, Standard and Premium, each with per-seat usage limits. That older model cannot continue past the organization's next contract renewal, so Priyanka marked the renewal date as the point where her arrangement has to change.